Effort on Claude Opus 5.5 defaults to `medium`, and Anthropic measured what that level adds over `low`. On its SWE-bench Pro subset, priced as a customer is billed, `low` solved 87.4% of tasks at $0.12 USD per solved task. At `medium`, the share solved rose to 92.8% and the cost to $0.22 USD per solved task. Scores on this subset cannot be compared with the public SWE-bench Pro leaderboard.